`max_iterations`, a key on the `user.define_outcome` event, controls the number of iterations in a Claude Managed Agents outcome (a session in which the harness grades each iteration against a rubric and the agent revises). The key is optional. Omitting it gives 3, and the largest accepted value is 20. This Python event sets it to 5, with `STARTER_RUBRIC` being a string of criteria:

```python
{
    "type": "user.define_outcome",
    "description": "Write a competitor-pricing report as report.md",
    "rubric": {"type": "text", "content": STARTER_RUBRIC},
    "max_iterations": 5,
}
```